The week of included Fable models, part of the Claude Fable 5.2 launch offers for Pro plans and standard seats on Team plans, ends on November 16, 2026 at 11:59 pm PT. At that point Fable 5.2, Fable 5.1, and Fable 5 go back to running on usage credits and no longer draw from the plan's weekly usage limits. Whatever remains of the allowance, which was up to 50% of weekly limits, doesn't carry over. An unused Fable limit reset, the one-time restoration of spent Fable usage, expires at the same moment.